`/clean_gone`, the branch cleanup command in Anthropic's Commit Commands Plugin for Claude Code, is meant to be run periodically, according to the plugin's README. The README calls it especially useful after merging multiple pull requests, and suggests it after remote branches have been merged and deleted or when the local branch list is cluttered with stale branches. It describes the command as safe to run because it only removes branches already deleted remotely.